**Commands whose exit code 1 isn't necessarily a failure in Claude Code**

Exit code 1 normally places a Bash command under Claude Code's failure output limit of about 10,000 inline characters. Ten commands are exceptions. They are the search commands `grep`, `rg`, `egrep`, `fgrep`, and `git grep`; `find`; the comparison commands `diff` and `git diff`; and `test` together with `[`. For those, exiting 1 can be treated like exiting 0, which Claude Code calls a valid result and allows about 30,000 inline characters by default.